**How long are local session transcripts kept?**

*We set a retention period for projects in claude.ai. Does that control how long the Compliance API keeps Claude Code transcripts from users' machines?*

It doesn't. Periods set for projects or artifacts have no effect on local sessions; only a period set for chats or for all data counts.

For a Claude Enterprise organization without HIPAA readiness enabled, captured local session content is kept for 6 years from capture by default. The organization that ran the session can override this with a finite custom conversation retention period, configured in claude.ai on the Data and privacy page under **Organization settings**. That period replaces the default in either direction, shorter or longer than 6 years. With only a projects period set, the default still applies to you. Organizations with HIPAA readiness enabled have a separate 30-day rule.